Claude might default to basic formatting when given a plain request such as "Create a spreadsheet." It can produce higher design quality, but it needs explicit prompting that design matters alongside functionality. The prompt should specify elements such as custom typography, specific color palettes, color-coded priorities, clean section headers and tight visual hierarchy.